Some counts in the Claude API's skill usage data can be read straight off a row, with no need to open a nested object. A row from the Get Skill Usage endpoint (`GET /v1/organizations/analytics/skills`, limited to Claude Enterprise organizations and keys scoped `read:analytics`) has three such numeric values at its top level. An abbreviated row shows where they are:

```json
{
  "distinct_user_count": 0,
  "enable_count": 0,
  "invocation_count": 0,
  "skill_name": "skill_name"
}
```

The three field names are `invocation_count`, `enable_count` and `distinct_user_count`.